**Q: I gave the infringement-triage skill a design patent number and expected a verdict. Why does it ask me for pictures instead?**

The `infringement-triage` skill, part of the ip-legal plugin in Anthropic's claude-for-legal repository, starts from the premise that Claude cannot see the patent drawings or the accused product directly. Its design patent triage is therefore mostly a request for materials plus a frame for the analysis. Claude is told to say, "I can't run the ordinary-observer test without seeing the patent figures and the accused product," and to ask for three things: the patent drawings (all figures, including any broken-line disclaimers), photos of the accused product from comparable angles, and any prior art designs you know of. Even with those materials, the skill flags issues and gives no verdict.